**Sharing upload state across server instances**

An MCP connector that runs on several instances needs upload state that all of them can use when Claude's second call comes in. One design stores the details in shared storage and sends Claude only a random lookup ID. Another embeds the details in the value itself, which then has to be sealed using authenticated encryption under a key held by all instances. In the experimental `io.modelcontextprotocol/files` extension, the value being protected is `requestState`.